**Q: Blast Radius is on Anthropic's GitHub. If it breaks, can I expect support or a fix?**

No support or maintenance is implied. Blast Radius, the Claude Code mod that holds a risky shell command and shows what it would change, is shared as-is as part of claude-code-playground, the anthropics/claude-code-playground repository. Its README states that it is not an official Anthropic product.

The authors describe it as a small, complete example of a mod that pauses a tool call and asks you to decide. For more on how it is shared, the mod's README points readers to the repository's root README and LICENSE.